Flutter Video Sessions, a use case in the partner-built Zoom plugin for Claude, defines a skill chain, meaning an ordered list of the plugin's skills to apply. The chain has two entries. The `video-sdk/flutter` skill comes first, and the `zoom-oauth` skill comes second. This ordering is the one given for building custom real-time video sessions in a Flutter mobile app.